**A colleague shared a skill with me in Claude. I figured Anthropic checks these before they reach me, so can I just start using it?**

Anthropic doesn't review skills that someone shares with you, and it doesn't review skills you upload yourself either. That matters because a skill's instructions, plus any scripts it carries, run as part of your conversation with Claude. Before you use your colleague's skill, open it and read its `SKILL.md` (the file that defines when the skill activates and what Claude should do) along with its other files. Do the same for a skill you upload.